# Troubleshooting: `401 Authentication failed` from an EKS Pod Using Workload Identity Federation

**Symptom.** A pod on Amazon EKS authenticates to the Claude API through Workload Identity Federation (WIF), which exchanges a projected Kubernetes token for an Anthropic access token. The exchange returns a `401` `authentication_error` with the message `Authentication failed`. The response is opaque and does not give the cause.

**Reproduce the exchange.** Run it by hand from inside the pod:

```bash
JWT=$(cat "$ANTHROPIC_IDENTITY_TOKEN_FILE")

curl -sS https://api.anthropic.com/v1/oauth/token \
  -H "content-type: application/json" \
  -d @- <<JSON
{
  "grant_type": "urn:ietf:params:oauth:grant-type:jwt-bearer",
  "assertion": "$JWT",
  "federation_rule_id": "$ANTHROPIC_FEDERATION_RULE_ID",
  "organization_id": "$ANTHROPIC_ORGANIZATION_ID",
  "service_account_id": "$ANTHROPIC_SERVICE_ACCOUNT_ID",
  "workspace_id": "$ANTHROPIC_WORKSPACE_ID"
}
JSON
```

**Read the deny reason.** It appears on the authentication history page in the Claude Console, at `https://platform.claude.com/keys/workload-identity?tab=history`.

**Check the audience first.** On EKS, the most frequent cause is a token whose `aud` claim does not match the federation rule. IAM roles for service accounts (IRSA) injects a default token with the audience `sts.amazonaws.com`, which is meant for AWS API calls. The Anthropic exchange needs a dedicated service-account token projected with `audience: https://api.anthropic.com`. Confirm that `ANTHROPIC_IDENTITY_TOKEN_FILE` points to that dedicated token.

**Check the issuer.** Compare the `issuer_url` of the registered federation issuer with the token's `iss` claim. The two have to match exactly. Every cluster needs its own registered issuer, so a pod on a new cluster needs an issuer for that cluster.

**Confirm the fix.** A working exchange responds with an `access_token` that begins with `sk-ant-oat01-`, along with `expires_in`, measured in seconds.